**How long should Claude's access to a site last in Claude Desktop?**

When a permission card asks whether Claude may use an external site in the Code tab's Browser pane, pick by duration. An approval that is stored on your device for the site, and that can be revoked in Settings, comes from **Always allow**. Access for at most 24 hours in the current session, cut short by quitting the app or archiving the session, comes from **Allow for this session**. For only the page Claude is on or opening, ending when that tab reloads or loads another page, choose **Allow once**. No card offers more than two of the three.